**Working out which browser versions are covered**

To tell whether an older browser still falls within support, count back two versions from whatever release is current. With Safari 18 as the latest release, versions 16 through 18 qualify, and with Chrome 140 as the latest, versions 138 through 140 do. Firefox 130 and Edge 130 would likewise cover 128, 129 and 130. This three-version window is the policy of the Zoom Meeting SDK for Web, as recorded by the browser support reference in the partner-built Zoom plugin for Claude, found in anthropics/knowledge-work-plugins.